**Q: If I switch incognito back off for the organization, do the chats in progress get cut off? Or do they turn into normal saved chats?**

Neither happens. When you turn `incognitoChatsEnabled` off again in Claude Desktop on third-party platforms (3P), users lose the ability to start new incognito chats, which are chats kept out of history and search. The ones that are already open continue, and the app still deletes them.

That deletion happens when the app quits or restarts, when the user signs out, or at the next start after a crash. While the app stays open, it happens after 30 days without use, or after the number of days in `chatSessionRetentionDays` if set. Deleted chats can't be recovered. The key applies to Claude Desktop 20.10192.0 or later.